**Q: Sent `subscriptions/listen` to an MCP server. What comes back, and how do I recognize messages from that subscription?**

First comes `notifications/subscriptions/acknowledged`. Under revision 2026-07-28 of the Model Context Protocol (MCP) specification, the server sends that acknowledgment after the client's `subscriptions/listen` request, which is the request a client uses to receive change notifications such as list changes and resource updates. The stream then stays open, and the `notifications/*` messages that follow are tagged with a `subscriptionId`:

```text
Client -> Server: subscriptions/listen
Server -> Client: notifications/subscriptions/acknowledged
(stream stays open)
Server -> Client: notifications/* (tagged with subscriptionId)
```

The `subscriptionId` tag is what marks a notification as belonging to the subscription.